Dele, a backend engineer, is adding a tenth tool to a server his team forked, and he worries about forgetting the rule that limits which agents callers may touch.

In the TypeScript MCP server quickstart for Claude Managed Agents (anthropics/claude-quickstarts, `managed-agents/mcp-server-typescript`), that rule is the `ALLOWED_AGENT_IDS` allowlist, and its check lives in one place: `src/scope.ts`. Each tool declares a scope when it is registered, and `src/tools.ts` runs the check from that declared scope.

Dele therefore writes his function in `src/managed-agents.ts` and adds a registration in `src/tools.ts` with its scope. If the scope he declares doesn't match the tool's schema, the tool throws when the server starts, so he sees the mismatch at launch. When he wants to read how the allowlist is enforced, `src/scope.ts` is the file to open.